**Claude search results: ZDR status, release status, platforms?**

The search results feature, which lets Claude cite your own content through `search_result` blocks, is eligible for zero data retention (ZDR). That eligibility has a qualifier: restrictions apply to Covered Models. The release status is stable rather than beta, and it is stable on each of the seven supported platforms:

- Claude API
- Microsoft Foundry
- Claude Platform on AWS
- Amazon Bedrock
- Amazon Bedrock (bedrock-runtime)
- Claude Models on Google Cloud (Google managed)
- Claude Models on Google Cloud (Anthropic managed)